Eight specialized skills span the whole development workflow of the Rill business intelligence platform, from project structure through to theming. In order, they are rill-development, rill-model, rill-metrics-view, rill-explore, rill-canvas, rill-connector, rill-rillyaml and rill-theme. All eight come packaged in one Claude marketplace plugin, which carries the same name as the platform: Rill.